**Availability of plugin support in Cowork**

Plugin support in Cowork, the feature that lets users bundle skills, connectors, slash commands, and sub-agents to specialize Claude, was released as a research preview. On the day Anthropic announced it, it was available to all paid Claude users. Anthropic invited them to start with its open-source collection, customize those plugins, or build something entirely new.